**Four sample requests and the plugin they illustrate**

"Analyze our current team utilization and forecast hiring needs for Q3" is a capacity planning request. "Compare proposals from three vendors and summarize trade-offs" shows vendor management. A customer relationship management system appears in the change management example, "Draft a change management plan for our CRM migration." For process documentation, the prompt asks for service level agreements: "Document our end-to-end order fulfillment process with decision points and SLAs." These four prompts are the examples that the Claude marketplace listing on claude.com gives for the Operations plugin.